**Q: A colleague told me the Claude apps gateway only accepts about a dozen keys in a policy's `desktop` block. Still true?**

That describes older gateways. Before Claude Code v2.1.232 on the gateway server, the `desktop` block in a `gateway.yaml` managed policy accepted a fixed list of 11 feature-gate keys, among them `chatTabEnabled` and `disableAutoUpdates`, and the gateway rejected every other key at boot. Before v2.1.227 it was narrower still: `chatTabEnabled` and `chatAdvancedFileAnalysisEnabled` were also rejected at boot.

The 11-key limit doesn't apply from v2.1.232 on. You write settings from Claude Desktop's managed configuration reference as flat key names, though some keys need a later gateway version, and keys Claude Desktop reads only from MDM or local files, such as `bootstrapUrl`, are rejected.